The `web_tools` limits on a self-hosted Claude Managed Agents server, namely allowed domains, blocked domains and the maximum content tokens per fetched page, can conflict with an agent that already exists. An agent might, for instance, list a domain that `web_tools.allowed_domains` leaves out. In that case, update the agent first and start sessions with it only afterward. The server also refuses to save agents that conflict with these limits.